**When to choose a subagent**

A subagent in Claude Code is a specialized assistant that runs in its own context window with specific tool access. It is the better choice over the main conversation in three situations:

- The task produces verbose output that you don't need in your main context.
- You want to limit which tools are available for the task.
- The work is self-contained and can return a summary.